`workspace_role` is the response field of the Claude API's Get Workspace Member endpoint that tells you which role a user has in a given Workspace. Call the endpoint with the Workspace ID and the user ID, then read the field from the returned `WorkspaceMember` object. The example response gives it the value `"workspace_admin"`.

```json
{
  "type": "workspace_member",
  "user_id": "user_01WxYzAbCdEfGhJkMnPqRsTu",
  "workspace_id": "wrkspc_01AbCdEfGhJkLmNpQrStUvWx",
  "workspace_role": "workspace_admin"
}
```